**Why Claude Code can say "done" too early, and what fixes it**

Claude ends a task in Claude Code at the point where the work appears finished. If nothing it can run reports whether the work is truly finished, appearance is its only guide, and the job of catching errors falls to the user. Those errors sit unnoticed in the meantime. The remedy is to hand Claude a runnable check with a pass or fail result, so it can edit, test, read the failure, repair and retest with no one supervising.